Charts saved from a website look normal in the browser, but after a data journalist's Python script encodes them for the Claude API, their backgrounds are solid black. The script calls Pillow's `.convert("RGB")` before encoding.

That bare conversion flattens transparent backgrounds, which are common in web charts, to black. The Claude Cookbook's zoom tool handles it in `pil_to_base64()`, which composites any non-RGB image onto white, using the alpha channel as the paste mask:

```python
import base64
from io import BytesIO
from PIL import Image as PILImage

def pil_to_base64(image, format="PNG"):
    if image.mode != "RGB":
        rgba = image.convert("RGBA")
        background = PILImage.new("RGB", rgba.size, "white")
        background.paste(rgba, mask=rgba.getchannel("A"))
        image = background
    buffer = BytesIO()
    image.save(
        buffer, format=format,
        **({"quality": 92, "subsampling": 0} if format == "JPEG" else {})
    )
    return base64.standard_b64encode(buffer.getvalue()).decode("utf-8")
```

Images already in RGB mode skip the compositing step. The returned string goes into the `data` field of a base64 image block for Claude.